# Hooks and MCP servers in a Claude Code plugin

Two plugin components in the `/plugin-dev:create-plugin` workflow, a command of the plugin-dev plugin for Claude Code, are defined by a JSON configuration file. Hooks provide event-driven automation and are configured in `hooks/hooks.json`. MCP (Model Context Protocol) integration connects external services such as databases and APIs and is configured in `.mcp.json`. Phase 5 of the workflow instructs Claude to use `${CLAUDE_PLUGIN_ROOT}` in both: in hooks for portability, and in the command and args of an MCP server.

For hooks, the workflow states a design preference and a placement rule. Prompt-based hooks are preferred when the logic is complex. When hook scripts are needed, they belong in `examples/`, not in `scripts/`. Two utilities, validate-hook-schema.sh and test-hook.sh, are used to test the work.

For MCP, the server type follows from where the server runs: a local server uses stdio and a hosted server uses SSE. The `.mcp.json` file also carries environment variables as needed and, if the server is an LSP, an extensionToLanguage mapping. Claude documents the required environment variables in the README and provides setup instructions.

Hooks are examined again in Phase 6, Validation & Quality Check. If the plugin has them, Claude runs validate-hook-schema.sh on `hooks/hooks.json`, tests the hook scripts with test-hook.sh, and verifies `${CLAUDE_PLUGIN_ROOT}` usage. The other component-specific steps of that phase concern skills, which the skill-reviewer agent checks for description quality, progressive disclosure and writing style, and agents, which need clear `<example>` blocks, specific triggering conditions and a run of validate-agent.sh.